A team that runs services in several languages can attribute Claude API requests to end customers from each of them without building the `anthropic-user-profile-id` header itself. Every client has an option that takes the customer's `uprof_` user profile ID and adds the header. Java calls `.userProfileId()`, PHP uses `userProfileID`, C# and Go use `UserProfileID`, and the `ant` CLI takes `--user-profile-id`. In the Anthropic Python SDK, where `profile_id` below holds the stored ID, the argument is `user_profile_id`:

```python
client = anthropic.Anthropic()

reply = client.messages.create(
    model="claude-opus-5-6",
    max_tokens=1024,
    messages=[{"role": "user", "content": "Summarize this ticket."}],
    user_profile_id=profile_id,
)
```